**Q: A colleague told me the grades 3–5 exit ticket in `k12-lesson-plan-creation` science lessons asks about something different from what the class investigated. True?**

Your colleague is right. The science reference for this skill, in Anthropic's k12-teacher-skills repository, calls for a new small phenomenon in the Exit Ticket, specifically not the one investigated. Students have 3–5 minutes to explain it by applying that day's crosscutting concept (CCC) or disciplinary core idea (DCI). The prompt template reads, "Use what you figured out today to explain why ___." The teacher then sorts the responses into three groups: *Got it*, *Almost there* and *Needs re-teaching*.